**My Claude Managed Agents job is to research competitors' public pricing pages, but the TypeScript example I copied has the web tools disabled. What do I change?**

That job needs the web as described, so enabling them is appropriate. In the `agent_toolset_20260401` toolset, `default_config` holds the default `enabled` and `permission_policy` settings, and each `configs` entry switches one named tool on or off. Flip the two entries in the `tools` array passed to `client.beta.agents.create`:

```typescript
tools: [
  {
    type: "agent_toolset_20260401",
    default_config: { enabled: true, permission_policy: { type: "auto" } },
    configs: [
      { name: "web_fetch", enabled: true },
      { name: "web_search", enabled: true },
    ],
  },
],
```

Don't copy this into every agent. For a general-purpose or open-ended job, `web_fetch` and `web_search` stay at `enabled: false`.